# Decision guide: sharing or publishing a Claude skill

A skill in Claude is a saved set of instructions for one task, such as `/first-week-plan`, an example HR skill that drafts a new hire's first-week plan from a team's template. Its creator has two ways to give colleagues access, and a few conditions determine which are open.

**Which plan are you on?** The two routes described here apply to Team and Enterprise plans.

**Is skill sharing off for your organization?** Both routes depend on this setting. When skill sharing has been turned off for the organization, you cannot share the skill with others or publish it.

**Who needs the skill?**

| Audience | Route | Conditions |
|---|---|---|
| Specific colleagues, such as your People partners | Share the skill with them | Team or Enterprise plan; skill sharing not off for the organization |
| Your organization | Publish the skill to the organization | The same two conditions, and your admin must allow publishing |

Sharing suits the case where a known group does the work, for instance the partners who prepare onboarding plans. Publishing is the alternative to picking individual people, and it carries one more requirement, the admin's permission. If the admin does not allow it, sharing with particular colleagues remains possible as long as skill sharing is on.

**What do your colleagues do next?** Partners need to turn the skill on. After that step, a partner can produce the first-week plan the same way its creator does, so plans for different hires follow one process no matter which partner prepares them.